Claude can produce an .xlsx dashboard, a .pptx presentation and a summary of key findings from a single program data file and a single prompt, provided that code execution and file creation is enabled in settings. In Claude Academy's "Visualize program data" example, the Excel workbook has five sheets: Executive Dashboard, Program Data (all source data with frozen headers and filters), Satisfaction Analysis, Learning Outcomes and Quarterly Comparison.